A motorsport blogger wants a striking visual for a post about a famous Italian racetrack, something readers can look around in, and he has no 3D modeling skills. Mapbox's listing for the Mapbox connector in the Claude marketplace offers an immersive 3D map as one thing users can build. The method is to describe a place and a mood. The listing's own example is the Monza circuit at dusk, and the result it describes is an interactive 3D scene with a camera that orbits the track. The blogger would give Claude the location and the atmosphere he has in mind, and Claude builds the scene using live Mapbox data.